Admin API keys aren't supported for setting up workload authorization grants (WAG), the request-only Claude API beta that lets a Claude Managed Agents agent call an MCP server as itself. Three authentication methods do work: CLI sign-in, Workload Identity Federation and a Developer API key. Whichever you choose, you need permission to create vaults and credentials in the workspace where your agents run. The `developer` organization role has it in the Default Workspace, and the Workspace Developer role has it in other workspaces.